**If our IT team has already set the rates as environment variables, the Claude for Manufacturing setup won't ask for them again. Is that right?**

Yes. Group 10 of the interview in the plugin's `onboarding` skill deals with four commercially sensitive values: labor rate, burden rate, margin rules and downtime cost per hour. Before asking anything, the skill has Claude check the four `MFG_*` environment variables by name, without printing their contents. Any variable that is set gets recorded as "set in environment", and that question is skipped. For whichever values remain, the skill wants the actual figures. The group is asked for real, not as a way of noting who at the plant holds the numbers.